**Q: Since `ant` works with Google Cloud, AWS and Microsoft Foundry, I figured every command runs everywhere. Can I use `ant beta:worker` on those?**

No. The `ant beta:worker` command of the Claude Platform CLI is not supported on Claude Models on Google Cloud (Anthropic managed), on Claude Platform on AWS, or on Claude in Microsoft Foundry. It isn't supported on Amazon Bedrock either. The `ant` CLI can connect to each of these platforms, but that support doesn't extend to this command, so moving from one of these clouds to another won't make it available. If you aren't sure whether your shell is currently set up for one of them, check which credentials are in use:

```sh
ant auth status
```